Migration to AWS (migration-to-aws) is a no-cost plugin listed in the Claude plugin marketplace on claude.com. According to its listing, the plugin assesses three kinds of information about a user's current cloud provider: usage, geography and billing data. From these it estimates and compares Amazon Web Services (AWS) services and pricing. Its output is a recommendation, which can be to migrate to AWS or to keep using the current provider.